A freelance marketer has linked Claude to a few services by picking them from a list. Now a scheduling vendor has sent her a server address to paste in, and she assumes Anthropic has checked it because Claude accepts it.

That assumption is wrong. The list she used is Claude's Connectors Directory, where some connectors are verified by Anthropic and others are community connectors. Pasting in the address of a remote MCP (Model Context Protocol) server creates a custom connector, and any connector a person adds themselves links Claude to an unverified service. Claude can access that service and perform actions in it.

If the scheduling service is already in the directory, she should connect it from there. Otherwise, she should add the URL only if she trusts the organization behind the server.